Finishing a voice conversation for the first time in Claude for iOS or Android, on a Free, Pro, Max, or Ultra plan, brings up a question about whether Anthropic may use voice chat data. A person who prefers to keep sharing off answers "Not now." A person who wants to help improve voice mode and dictation answers "Allow," which is the tap that opts in to voice recording sharing.